Getting a hearing covered at ABC Legal ends with a coordinator's confirmation, but checking attorneys' availability, emailing them and reading their answers about availability and pricing is handled by the Attorney Coverage Agent. Confirming that a hearing or case is properly filed and really takes place on the stated date falls to another agent, which visits the court website in a browser for every incoming job, adjusts the job to match what it finds, and flags jurisdictions, courts and statute-of-limitations timeframes. That one is the job-verification agent. The legal document delivery company runs both as part of its Claude Managed Agents fleet.